# Questions and answers: evidence in the Common Room call-prep skill

**What does the skill produce for an upcoming call?**
The call-prep skill in the Common Room plugin for Claude synthesizes four things: the call objective, 3–5 talking points, 2–3 likely objections or topics the customer may raise, and a recommended outcome. The objective is one of discovery, demo, expansion, renewal or QBR.

**What must a talking point be based on?**
Each one is grounded in a specific signal. With company context, meaning what the user's company sells and who it sells to, the point is also tied to the user's product.

**Can Claude supply plausible deal details to round out the prep?**
No. The skill forbids inventing proposals, competitor comparisons, pricing, trial terms or objections that a tool call didn't return.

**What evidence backs a call log?**
A quote or timestamp accompanies every extracted item. The items are the meeting type, product feedback and feature requests, objections, commitments with owners and dates, the next meeting if one was booked, and each attendee's role. A role is recorded only when the transcript, recording or notes show it.

**Where do objections and next steps end up?**
They go in one proposed note on the organization, together with a summary. Next steps carry owners and dates.

**How is a role such as "Champion" recorded?**
It is proposed as a tag, and the post-call table lists attendee, tag and evidence. Claude looks up existing tags with commonroom_list_objects (objectType Tag) and reuses them. A missing tag is created with commonroom_create_object (objectType Tag, entityType contact), and tags are applied with commonroom_update_object once the seller approves.